**Odd one: `BetaManagedAgentsBashToolConfigParams` still has an enum for `type` in Anthropic's Java SDK v3. Was it missed when the others were removed?**

No, that is the rule working as stated. The SDKs for Claude API version 2026-10-21 removed a one-value enum only where the field is required, meaning a mandatory field that can hold a single value. An optional `type` keeps its enum, and the `type` of `BetaManagedAgentsBashToolConfigParams` is optional. Other languages show the same split among their beta classes: `Anthropic\Beta\Environments\BetaPackages` keeps its enum in PHP, and `Anthropic::Beta::BetaManagedAgentsGlobToolConfigParams` keeps one in Ruby SDK v2. Check whether a field is required before you delete an enum reference during the migration.